**How to connect Google Calendar to Claude, and what to ask for**

1. Open the Google Calendar listing in the Claude marketplace at claude.com/marketplace/plugins/google-calendar.
2. Select "Add to Claude". The link opens in a new tab.
3. With Google Calendar connected, ask Claude to show your schedule, manage your events or coordinate a meeting.

**Requests that the connection covers**

You can ask Claude to search your calendar for an event, or to check whether you are available at a given time. If you need an opening, Claude can find free time slots. It can create a new event or update one that already exists, and it can respond to invitations. Before a meeting, it can help you prepare.

**Tools that come with it**

A tool is a named operation that Claude can use in the connected service. The Google Calendar listing provides nine of them:

```
create_event
delete_event
get_event
list_calendars
list_events
respond_to_event
search_events
suggest_time
update_event
```

Several names line up with the abilities above. Searching for events matches `search_events`, creating and updating events match `create_event` and `update_event`, and responding to invitations matches `respond_to_event`. The list also includes `delete_event`, although deletion is not among the abilities that the listing's description spells out. The remaining four tools are `get_event`, `list_calendars`, `list_events` and `suggest_time`.